**Checking whether a brand folder fits in Claude Desktop on 3P**

A 25 MB picture in a brand folder won't be added when the folder becomes a design system in Claude Desktop on third-party (3P), because files over 20 MB are skipped. The whole folder also has a ceiling of 256 MB and 4,080 files. Versions earlier than 20.10192.0 accept only 1,024 files. Besides size, the folder's place on disk can matter: if an admin has set `allowedWorkspaceFolders`, the folder has to sit within an allowed folder. These rules cover design systems added on one computer through **Settings > Design systems**.